**Q: What credentials does the plugin analytics endpoint need? Will any API key from our org work?**

No, the key has to carry a specific scope. Requests to the Analytics API endpoint `GET /v1/organizations/analytics/plugins` are authenticated with an API key that has the `read:analytics` scope, and a Primary Owner creates that key. If you aren't a Primary Owner, ask one to create it for you. The endpoint is available on the Enterprise plan and returns per-plugin, per-day install and invocation counts across Claude Code and Cowork.